The Google Calendar connector lets Claude read your calendar only when your request calls for it, apart from two exceptions. The first is Claude Duet, which checks your connected apps every few hours. The second is Claude Meetings, a beta feature that also uses your Google Calendar connection and works differently.